A process engineer reviewing an investigation of undersized bores is told that the line was stable. He asks to see the numbers behind that statement.

The root-cause-capa skill in Anthropic's Claude for Manufacturing plugin requires them whenever measurements exist. Five SPC (statistical process control) rows appear in its figures block of computed numbers: the centreline, the UCL (upper control limit), the LCL (lower control limit), the basis, and the run rule checked with its result. The basis states which chart was used, how many points and which runs.

These rows are printed when the process was in control, when the run rule found nothing and when the finding is thin, because "computed, no drift found" is a result. Only a run with no measured characteristic leaves them out, and that run says so under checks that could not run.